Released NextGen sample questions on the NCBE site are treated as the current authority on format when a student is preparing for the NextGen Bar Exam, and Claude is to point the student there and mimic their structure. Topics come from the student's NCBE-listed subject outline. The resulting questions integrate foundational concepts across subjects and include some shorter selected-response scenarios; classic MBE items are set aside, and the student is told about the switch. These directions are part of bar-prep-questions, a skill in the law-student plugin of Anthropic's claude-for-legal repository.